**Reusing AWS terms instructions for Google Cloud**

*A friend at another company sent me their notes for accepting the EFS terms on Claude Platform on AWS. We're on Claude Models on Google Cloud (Anthropic managed). Same procedure, I assume?*

The entry point is shared, but each platform has its own instructions. On either one, an admin starts at the Claude Console's Grants or Programs page and clicks **Open Verification Portal**. From there, accepting the Enterprise Frontier Safeguards (EFS) terms follows a platform-specific set: "Accept the terms on Claude Models on Google Cloud (Anthropic managed)" or "Accept the terms on Claude Platform on AWS." Your admin should use the Google Cloud set, since that's the platform you run on, and leave your friend's AWS notes aside after the portal opens.